On her team's self-hosted runner, a DevOps engineer saw Claude Code report edits in files that nobody had touched, and one diff failed outright. The repository relies on custom git filters, which transform files as git reads them, and it is checked out as a partial clone to save time.

The cause was a breaking change in Claude Code 2.1.348, released December 15, 2026. On the self-hosted runner, git reads without workspace trust skip most of a clone's filters. Plain Git LFS is the exception and is not skipped. As a result, diffs can fail or show false edits, and partial clones may need a full fetch.

For sessions without workspace trust, she should verify surprising diffs in filtered files before acting on them, and do a full fetch where a partial clone causes trouble.